**Viewing adoption without code, and where raw events live**

*Two questions about Claude analytics. Can I look at adoption numbers without writing a script? And I assumed the analytics APIs also expose raw activity events and conversation content. Do they?*

For the first, yes. The Analytics dashboard in claude.ai, at claude.ai/analytics/activity, shows engagement and adoption data right in the product, so you don't have to fetch it programmatically.

For the second, you want a different API. Governance and auditing use cases, which include individual user actions, raw activity events, and conversation content, belong to the Compliance API. The Claude Code Analytics API and the Claude Enterprise Analytics API are product analytics tools that report metrics such as daily sessions, commits, and active-user counts.